Yuki's company keeps its encryption keys in a central AWS account, separate from the account that holds its Claude workspace on Claude Platform on AWS. She needs to know what value identifies the key, what kind of key qualifies, and whether the separate account is a problem.

The Anthropic Terraform provider's description of `external_key_id`, the Workspace's customer-managed encryption key setting on `anthropic_beta_workspace`, gives three rules for Claude Platform on AWS. First, the value for an AWS KMS key is the key's ARN. Second, the organization's own key must be a single-Region key in the same Region as the Workspace. Third, a key outside the Workspace's AWS account can be attached only by updating an active Workspace.

Since Yuki's key is in another account, she attaches it as an update to an already active Workspace. The attachment is permanent, as the field is write-once.